**Q: If everyone in my Zoom meeting goes off into breakout rooms, host included, does the main meeting just wait for us?**

Not reliably. The breakout-rooms reference in the meeting-sdk skill of the Zoom plugin for Claude (in the GitHub repository anthropics/knowledge-work-plugins) warns that when no participant remains in the main session while breakout rooms are running, the main session may close after a timeout. The main session is the meeting itself, as opposed to the smaller groups that the host splits participants into. The reference's advice is to make sure at least one participant stays there, and that participant can be either the host or a bot. If your host plans to join a breakout room, leave a bot in the main session.